One set of four top-level keywords describes the contact record in Anthropic's raw-schema examples for Claude's structured outputs (replies constrained to a JSON schema): `type`, `properties`, `required`, and `additionalProperties` with the value `false`. What holds those keywords depends on the SDK language. TypeScript writes them as a plain object literal. Go uses a `map[string]any`, C# a `Dictionary<string, JsonElement>`, and Java a `JsonOutputFormat.Schema` assembled with one `putAdditionalProperty()` call per keyword. The TypeScript form looks like this:

```typescript
jsonSchemaOutputFormat({
  type: "object",
  properties: { name: { type: "string" } },
  required: ["name"],
  additionalProperties: false
} as const)
```